**Briefing: the Tella plugin for Claude**

Tella is a plugin listed in the Claude marketplace at claude.com/marketplace/plugins/tella. Its purpose, in the words of its listing, is to "Edit your Tella videos with Claude."

**What the plugin does**

The plugin has two parts. It connects the Tella MCP server, where MCP stands for Model Context Protocol. It also adds skills, which cover particular kinds of video work.

**What the skills cover**

The marketplace listing names ten areas of work for the Tella plugin's skills, in this order:

1. Removing mistakes
2. Auto cuts
3. Layouts
4. Shorts
5. Planning videos
6. Launch and changelog videos
7. Titles
8. Callouts
9. Transitions
10. Camera moves

**How to read the list**

Although the plugin is described as a way to edit Tella videos, the list reaches beyond editing tasks such as removing mistakes and auto cuts. Planning videos is one of the named areas. Two entries refer to kinds of video and not to single edits: Shorts is one, and launch and changelog videos is the other. The remaining five entries are layouts, titles, callouts, transitions and camera moves.